**How to inspect the JWT after a Workload Identity Federation 401**

In Workload Identity Federation (WIF), `POST /v1/oauth/token` exchanges a JWT from your identity provider for an Anthropic token. Several unrelated JWT problems produce the same `401 authentication_error`. These steps separate them.

1. **Compare the issuer.** The `iss` claim has to equal the `issuer_url` registered with Anthropic byte for byte. A differing scheme or an extra trailing slash is enough to fail. Print the claim with:

```bash
jq -rR 'split(".")[1] | gsub("-";"+") | gsub("_";"/") | @base64d | fromjson | .iss' <<< "$JWT"
```

2. **Check the signing keys.** Anthropic verifies the signature against the issuer's JSON Web Key Set (JWKS). The exchange is denied when the JWKS fetch fails, when the set is stale, or when the signing key is missing from it. An issuer in `inline` mode must be updated with the rotated keys. For `discovery` or `explicit_url` mode, confirm that the JWKS endpoint is reachable on port 443.

3. **Check expiry.** Decode the full claim set and read `exp`:

```bash
jq -rR 'split(".")[1] | gsub("-";"+") | gsub("_";"/") | @base64d | fromjson' <<< "$JWT"
```

An `exp` further in the past than the 30-second skew window allows causes a denial. Confirm that the identity provider is projecting a fresh token and that the Anthropic SDK is rereading the token file.

4. **Compare claims with the rule.** A JWT can verify and still fail the federation rule's `match` block, the set of conditions that decides which tokens the rule accepts. Go through the decoded claims one at a time. `subject_prefix` is case-sensitive, so a `sub` starting with `repo:Acme-Corp/` fails a prefix of `repo:acme-corp/*`. `audience` needs an exact element match in `aud`.